**The `tools` option in the Python Claude Agent SDK**

`tools` is an option on `ClaudeAgentOptions` that controls the base set of available tools. Version 0.1.12 of the Python Claude Agent SDK added it to match the TypeScript SDK. It supported three modes: an array of tool names specifying which tools are available, an empty array that disables all built-in tools, and a preset object that selects the default Claude Code toolset.

```python
ClaudeAgentOptions(tools=["Read", "Edit", "Bash"])
ClaudeAgentOptions(tools=[])
ClaudeAgentOptions(tools={"type": "preset", "preset": "claude_code"})
```